An HVAC contractor asks Claude for his first round of prospect emails and wonders how it will learn the way he writes. Nothing about his style has been saved yet. The outreach-composer skill in Anthropic's Small Business plugin handles this by building a voice profile, a record of the owner's writing habits, from evidence.

The skill calls the owner's own sent mail the best source by a wide margin. It tells Claude to pull 15 to 30 of the owner's sent messages to customers and prospects from Gmail or Microsoft 365. One check comes first: Claude is to confirm that the mailbox is the owner's, following `../../shared/tenant-scope.md`. The reason is that sent mail from another tenant, meaning an account that is not the owner's, would teach the wrong voice.